A developer in her first week at a company is asked to change something about a customer's account in the identity platform the team uses. She does not yet know what the platform calls that change, or which details it needs from her.

She does not have to know the operation's name if she uses the WorkOS connector for Claude, which manages a WorkOS workspace in plain language. Through the connector, Claude can list the supported WorkOS operations and their inputs, then pick the right one for her request. That matters because the connector spans 300+ operations across the WorkOS platform. She can either ask Claude what operations are available and what inputs they take, or describe the change she wants and let Claude select the matching operation.